Claude Code can have Claude work out an approach before any coding begins. The planning happens either in plan mode or in a sidebar, and the tool that starts it is `EnterPlanMode`. A second built-in tool covers the other end of the process by putting the plan forward for approval and leaving plan mode, and its name is `ExitPlanMode`.